To write test fixtures for a travel-planning service, Anneliese needed a realistic sample of what comes back after successfully fetching one stored note. She preferred mirroring the real field names to inventing her own.

The Claude API's beta Retrieve a Memory endpoint has this example 200 response:

```json
{
  "id": "id",
  "content_sha256": "content_sha256",
  "content_size_bytes": 0,
  "created_at": "2019-12-27T18:11:19.117Z",
  "memory_store_id": "memory_store_id",
  "memory_version_id": "memory_version_id",
  "path": "path",
  "type": "memory",
  "updated_at": "2019-12-27T18:11:19.117Z",
  "content": "content"
}
```

It has ten fields. Two are timestamps (`created_at`, `updated_at`), three are identifiers (`id`, `memory_store_id`, `memory_version_id`), and `type` carries the value `"memory"`. The remaining four are `path`, `content`, `content_size_bytes`, and `content_sha256`. Anneliese adds a second fixture in which `content` is `null`, since that is what a response using `view=basic` contains.